The secrets store at a regional brewery holds one entry named "Claude key", and a developer plugs it into a new report on how the sales team uses Claude. Every call fails. When she blanks the secret as an experiment, the response doesn't change at all.

Her report calls the Claude Compliance API, and the stored value starts with `sk-ant-api03-`, which marks a Developer API key. The Compliance API does not accept that key type, so sending one usually gets the same answer as sending no key: status 404, type `not_found_error`, message `Not found`.

Two endpoints answer such requests with 401 `authentication_error` instead:

```text
GET /v1/compliance/organizations/{organization_id}/settings
GET /v1/compliance/organizations/{organization_id}/security_posture
```

She needs a Compliance Access Key (`sk-ant-api01-...`) or a Console Admin API key (`sk-ant-admin01-...`), sent in the `x-api-key` header.